With `ant beta:sessions connect`, the Anthropic CLI (`ant`) provides an interactive session viewer for Claude Platform. The viewer has keybindings, and it shows a prompt where a tool call can be allowed or denied. Adding the `--web` flag provides a local viewer instead. That local viewer comes with its own rules for its URL and its lifetime. The `beta:` prefix is part of the command name.